**Getting plain text out of a batch result in Ruby**

*So my Claude API Message Batch finished and I can see succeeded results, great! But `result.message.content` isn't a string like I expected. How do I get just the words Claude wrote, using the Ruby SDK?*

`content` is a collection of content blocks, each with a `type`. Keep the blocks whose type is the Symbol `:text`, take their `text`, and join the pieces:

```ruby
client.messages.batches.results_streaming(batch.id).each do |entry|
  result = entry.result
  next unless result.type == :succeeded
  text = result.message.content.filter_map { |block| block.text if block.type == :text }.join
  puts "[#{entry.custom_id}] #{text}"
end
```

`filter_map` drops the `nil` produced for any non-text block, and `join` makes one String. Check `result.message.stop_reason` too, since succeeded results include refused and cut-off replies.